A rotation student has thought through which parts of his project are firm and which are negotiable, and his mentor asks for something short in writing. The Parameter Fixation Strategy reference in Anthropic's bio-research plugin specifies its deliverable as a 2-page Parameter Strategy Document. Page 1, "Current State and Analysis," opens with a parameter inventory, a table of the choices that define the project:

| Parameter | Current Status | Strategic Rationale | Flexibility |
|---|---|---|---|
| System | Fixed: [X] | [Why] | Can float if: [condition] |
| Question | Floating: [Y,Z] | [Why] | Constrained by: [X] |
| Tool | [Status] | [Why] | [Contingency] |
| Application | [Status] | [Why] | [Contingency] |

Fixed means the choice must stay, and floating means it could change. He replaces the placeholders with his own status, reasoning and conditions for each of the four rows.